Over a year, a freelance marketer named Leila has hooked a dozen apps up to Claude, and she wants her conversations to have more room for her actual work without disconnecting anything.

Claude's Tool access setting controls how connectors (Claude's links to outside apps and services) load in a conversation. To reach it, she clicks the "+" button in the lower left corner of the chat or types "/", hovers over "Connectors," then "Tool access," and picks a mode. Auto is the default and works well for most users. Anyone with 10 or more active connectors should consider switching to On demand, which gives conversations more room. With twelve active, Leila is past that mark, so On demand is the mode to try.